**`spendLimits.increaseRequests.list` and `.retrieve` (Anthropic TypeScript SDK)**

`client.organization.spendLimits.increaseRequests.list` lists spend limit increase requests with GET /v1/organizations/spend_limit_increase_requests and returns a `SpendLimitIncreaseRequestsPageCursor`. `client.organization.spendLimits.increaseRequests.retrieve` fetches one request with GET /v1/organizations/spend_limit_increase_requests/{spend_limit_increase_request_id} and returns a `SpendLimitIncreaseRequest`. `list` takes a parameters object, whereas `retrieve` takes only the ID of the increase request.

```ts
client.organization.spendLimits.increaseRequests.list({ ...params })
client.organization.spendLimits.increaseRequests.retrieve(spendLimitIncreaseRequestID)
```